One Python call to Claude Platform on AWS can give you three things: the AWS request ID for AWS tooling and support, the Anthropic request ID for Anthropic support, and the reply itself. The IDs come from the response headers, and the reply comes from parsing the response. The method that exposes both is `client.messages.with_raw_response.create` on `AnthropicAWS`, a client that is in beta.

```python
from anthropic import AnthropicAWS

client = AnthropicAWS()

response = client.messages.with_raw_response.create(
    model="claude-opus-5-6",
    max_tokens=1024,
    messages=[{"role": "user", "content": "Name three rivers."}],
)

aws_id = response.headers.get("x-amzn-requestid")
anthropic_id = response.headers.get("request-id")

message = response.parse()
print(aws_id, anthropic_id, message.content)
```